A cloud provider may expect its own exact ID for a model, and with the `foundry` provider that ID is a deployment name. A self-hosted Claude Managed Agents server handles this with a map whose keys are model IDs and whose values are the provider's IDs. For `foundry`, an entry with placeholders reads:

```yaml
<model ID>: "<deployment name>"
```

The map is also available for `bedrock` and `vertex`, and for no other provider. You write it in the server's settings file, the only place that accepts it, as `inference.model_id_overrides`.